**The Cobrowse Preflight Runbook in the Zoom Plugin**

The anthropics/knowledge-work-plugins repository on GitHub includes a partner-built Zoom plugin, a Claude plugin for planning, building and debugging Zoom integrations. Its `cobrowse-sdk` skill contains a file named `RUNBOOK.md`, titled "Cobrowse 5-Minute Preflight Runbook". A developer is meant to go through it before deep debugging, because it quickly catches the most common Zoom Cobrowse failures.

The runbook is clear about its own status. It calls itself an operational convention that is recommended, and says that it is not a required skill file. The standard entrypoint for an agent skill is `SKILL.md`, which the runbook also describes as a navigation convention for larger skill docs.

Its first check concerns roles. A Zoom Cobrowse session involves two parties with different jobs: the customer role, identified by `role_type=1`, starts the session, and the agent role, identified by `role_type=2`, joins it. The runbook warns that a demo built around one generic role should expect broken join behavior.

The two roles also act in a recommended order. The customer side goes first: it obtains a customer JWT (JSON Web Token) and starts the session. A PIN is then generated on the customer side and arrives through the `pincode_updated` event. After that, the agent obtains an agent JWT and joins with that PIN. According to the runbook, starting the agent flow before the customer session is active often causes join failures, so role setup and session order are both worth confirming before any deeper investigation.